Code that drives Anthropic Sandbox Runtime (srt) as a library uses `SandboxManager` to manage the sandbox and `SandboxViolationStore` to track violations. For typing, the available TypeScript types are `SandboxRuntimeConfig`, `NetworkConfig`, `FilesystemConfig`, `IgnoreViolationsConfig`, `SandboxAskCallback`, `FsReadRestrictionConfig`, `FsWriteRestrictionConfig` and `NetworkRestrictionConfig`. All of these are imported from one package, `@anthropic-ai/sandbox-runtime`.

```typescript
import {
  SandboxManager,
  type SandboxRuntimeConfig,
} from '@anthropic-ai/sandbox-runtime'
```